A second-year student at a law school clinic is meeting a new client who came in about a landlord dispute but also mentions trouble at work. The student worries about missing an issue outside the obvious area, and afterward he has to write up the case for his professor.

Claude for Legal, Anthropic's repository of legal plugins, covers both steps in its `legal-clinic` plugin. Clinic Intake, run with `/legal-clinic:client-intake`, carries out structured client intake with cross-area issue spotting and conflict flags. Case Memo Scaffold, run with `/legal-clinic:memo`, produces a case analysis memo scaffolded in IRAC form (issue, rule, application, conclusion) and flags the research gaps, so the student can see where more work remains. Both outputs are drafts for attorney review, not legal advice or a legal conclusion.